**Finding what to change when Claude Code usage is high**

Subscribers on Pro, Max, Ultra, Team, or Enterprise plans can get advice from Claude Code on what is driving their consumption. A behavior that accounts for at least 10% of recent usage, such as cache misses or long context, comes with a suggested change. That advice appears in the breakdown displayed by the `/usage` command, entered at the Claude Code prompt.